**Which SDK version and model the specialist-team example runs on**

With no environment overrides set, the agents and the advisor (a model the coordinator agent consults) both run on `claude-opus-5` in the Claude Cookbook's multiagent example for Claude Managed Agents (beta), published May 3, 2026. Setting `COOKBOOK_MODEL` changes the agent model, and `COOKBOOK_ADVISOR_MODEL` changes the advisor model. Reproducing the example in Python starts from this install command, whose version constraint is `anthropic>=0.121.0`:

```
pip install -qU "anthropic>=0.121.0" python-dotenv
```

After installation, a client with no arguments is created:

```python
client = anthropic.Anthropic()
```